**Q: I've shipped a few apps before, and the backend setup always eats my first week. With Floot and Claude, do I still need to stand up my own servers for logins and data?**

According to Floot's listing in the Claude marketplace, you don't need to set up any servers. Floot says every project comes with five things: a database, user sign-in, file storage, email and push notifications. Logins fall under user sign-in and stored data falls under the database and file storage, so both of your examples are on that list. The claim applies to every Floot project. The plugin's tool list also has tools named for database work, among them `execute_sql`, `query_database` and `pull_database_schema`.